**Two teams here both use Microsoft Foundry, yet they disagree about which Claude models do background compaction. Who's wrong?**

Possibly neither, because Foundry has two lists for background compaction (beta), the async way of summarizing a conversation while it continues. Microsoft Foundry (hosted on Anthropic) supports 17 models, the same list as Claude Models on Google Cloud (Google managed). Microsoft Foundry (hosted on Azure) supports seven: Claude Opus 5.5, Opus 5, Opus 4.8, Sonnet 5.6, Sonnet 5.5, Sonnet 5 and Haiku 5.5. Ask each team which hosting it runs on. A team using a Fable or Mythos model such as Claude Fable 5 or Claude Mythos 5.1 is covered by the Anthropic-hosted list only, since the Azure-hosted list includes neither family.